Marisol had just inherited the administrator duties for her agency's Claude for Government deployment. On her second day she opened a settings page, found a toggle she didn't recognize, and also got a note from a team lead asking whether anyone was about to run out of usage. Her first plan was to click through every member by hand.

Ask Claude handles both questions. It is a panel in the Claude for Government admin portal where administrators ask Claude about Claude for Government and about their own deployment. She can type "What does this setting do?" or "Which members are near a usage limit?" and read the answer in the panel.

In Ask Claude, Claude can read parts of the deployment but can't change anything. If an answer leads Marisol to adjust a setting, she has to make that change herself.